To name an agent, choose its tools and sub-agents, write its system prompt and set the first test prompt for attendees, the author of a breakout (an agent scenario in Anthropic's agent-sdk-workshop repository) assigns five Python variables. The name goes in `AGENT_NAME`, tool categories picked from COMPONENTS.md go in `TOOL_CATEGORIES`, sub-agents in `SUBAGENTS`, the prompt in `SYSTEM_PROMPT`, and the first test prompt in `DEFAULT_TASK`. For example:

```python
AGENT_NAME = "My Agent"
TOOL_CATEGORIES = ["knowledge"]
SUBAGENTS = ["researcher"]
SYSTEM_PROMPT = """You are a ..."""
DEFAULT_TASK = "The test prompt attendees will run first"
```

All five are set in the breakout's `config.py`.